A batch of messages arrived at Wei's marketplace company labelled by Anthropic as a cyber matter. After reading them, Wei concluded that they did break policy, but as a scam. He wonders whether he has to repeat the label he was given or can report what he actually found.

He can report his own finding. Respond to Review Case, a beta endpoint of the Claude API, has an optional `policy_categories` body parameter for the categories the reviewer found were violated. The values need not match those of the compliance review case itself, which is Anthropic's record of the flagged messages:

```json
{
  "determination": "violation",
  "policy_categories": ["fraud"]
}
```

The count depends on the determination. Wei sends one to four categories with `violation` and none with `no_violation`. Each value can appear only once in the list.